The claude-md-improver skill in Anthropic's CLAUDE.md Management plugin includes a user tip titled "Keep it concise". It advises that a CLAUDE.md file, which supplies project context to Claude Code, should be human-readable, and it prefers dense content over verbose content. Conciseness is also one of the six criteria that the skill scores when it audits a file, where the check is for verbose explanations or obvious information.